Users of a journaling companion can tap any old entry in the chat and fix a typo. One does so in the seconds after the backend has asked for a summary of those entries and before the summary has been swapped in.

That edit should not reach the history sent to the Claude API. With on-demand compaction (beta `compact-2026-09-04`), nothing before the `compaction` block is sent once the block is adopted. Yet the kept turns, the ones appended after the compaction request, are still checked against the summarized messages as they stood when that request was sent.

So the summarized messages stay untouched from the moment the compaction request goes out until the first request that puts the block in their place. The companion can keep taking turns against the full history in that window, appending only.